**Finding the runner, environment and secret creator behind a session**

Which runner spawned a Claude Code session in a self-hosted environment (in public beta on Team and Enterprise plans)? The session JWT in `CLAUDE_CODE_SESSION_ACCESS_TOKEN` answers with `ccr:runner:<runner_id>`, found at `act.act.sub`, since `act.act` represents the runner. One step deeper, the value `ccr:pool:<pool_id>` names the environment and lives at `act.act.act.sub`. The final link is the identity that created the environment secret used for the runner's registration, recorded at `act.act.act.act`, where the `act` delegation chain stops.